**Why a hosted icon URL doesn't work for an MCP App in Claude**

An icon that lives at a web address won't appear on an MCP App, because Claude never retrieves icons from URLs. The hosted entry doesn't have to be deleted: when other clients rely on an `https:` icon, it may remain in the server's `icons` list as long as an inline entry comes before it. What Claude needs is the image itself embedded in the declaration, beginning for example with `data:image/png;base64,`. That inline `data:` URI belongs in the icon's `src` field.